A product marketer at a language-learning app has read a rival's homepage many times. She asks what else the rival itself puts out that could show how it thinks and sells.

The `competitive-brief` skill in the Marketing plugin of Anthropic's `knowledge-work-plugins` repository calls such material primary sources, meaning intelligence that comes directly from the competitor. It lists seven, each with something to look for. The website offers the homepage, product pages, pricing, about page and careers. The blog and resource center show content themes, publishing frequency and depth. Social media profiles show messaging, engagement and content strategy. Product demos and free trials reveal UX, features and the onboarding experience. Webinars and events show topics, speakers and audience engagement. Press releases and the newsroom carry announcements, partnerships and milestones. Job postings serve as hiring signals.